After a long weekend of work on Anthropic's C# SDK, Grace has a branch holding a bug fix, an unrelated new helper and a batch of files whose line endings the formatter corrected. She wants to get it reviewed without having it bounced back.

The CLAUDE.md guide in the anthropic-sdk-csharp repository asks for one logical change per pull request, opened against the current default branch. It warns that big mixed PRs tend to get sent back to be split. Formatting-only churn, line-ending fixes included, belongs in its own commit. Grace splits the bug fix and the helper into two pull requests, bases each on the current default branch, and moves the line-ending corrections into a separate commit that contains nothing else.